Coaches using a personal-training app complain that the mute and camera buttons sometimes show the wrong state, especially after a call drops and comes back. The app's lone developer built it with the Zoom Video SDK in Flutter.

The Zoom plugin for Claude, in Anthropic's knowledge-work-plugins repository, has a Flutter troubleshooting guide with three checks for media controls that appear inconsistent. First, check permission states for the camera, the mic, and storage where needed. Second, re-check helper availability after a session reconnect, without assuming that the SDK's helpers are still available. Third, use event-driven status updates rather than optimistic UI assumptions.

An optimistic UI changes a button as soon as it is tapped, on the assumption that the action worked. With event-driven updates, the button changes when an event reports the new status, so it reflects what the session reported.